**Planning Secondary Endpoint Analyses with the FDA Clinical Protocol Template**

Anthropic's GitHub repository anthropics/healthcare contains a clinical-trial-protocol skill, and one of its assets is the file FDA-Clinical-Protocol-Template.md. The template is a suggested format for Phase 2 and 3 trials funded by the National Institutes of Health (NIH) and run under an FDA Investigational New Drug (IND) or Investigational Device Exemption (IDE) application. Within Section 9.4, Statistical Analyses, it includes 9.4.3 Analysis of the Secondary Endpoint(s), 9.4.4 Safety Analyses, 9.4.5 Baseline Descriptive Statistics and 9.4.6 Planned Interim Analyses.

Section 9.4.3 begins, for each secondary endpoint, with dependence: the writer notes whether the analysis depends on the findings of the primary endpoint. The writer then defines the measurement, explains its calculation if that is not readily apparent, gives its scale (nominal/binary/categorical, ordinal or interval), and states whether it is a single endpoint/summary measure or a repeated measure.

The statistical procedure comes next. The template's examples are multiple regression, repeated measures mixed models, logistic regression and Analysis of Covariance (ANCOVA). The protocol describes the model's covariates and factors, gives a rationale for the covariates, and explains how they will be selected to achieve a parsimonious model. A decision to defer covariates to the statistical analysis plan (SAP) must be indicated.

Results may be presented, for example, as adjusted least-squares means (LSMEANS) with standard errors, odds ratios with 95% confidence intervals, prevalence rates or number-needed-to-treat. The protocol also describes assumption checks (for example proportional hazards, transformations or, when appropriate, nonparametric tests) and the analysis populations from Section 9.3.

Imperfect data need a plan too. The template asks how missing data will be handled, including the imputation technique, if any, with justification, and how outliers, nonadherence and loss to follow-up will be approached.